A developer of a project-planning tool imports saved Claude conversations from a partner's account. While debugging why earlier reasoning went unused, she confirms the model is unchanged and that nothing in the history was edited.

The originating account is still worth examining. Preserved thinking, the feature that determines whether a model can use a thinking block sent back from an earlier turn, includes account conditions. The Claude API can drop blocks that come from an account that isn't in good standing.

This is in addition to another rule: blocks from certain models, including Claude Opus 5.6 and Claude Haiku 5.5, work only in the account that produced them or a linked one. To see what happened on a given request, she can read `input_transformations` in the response, which lists the thinking blocks that the API dropped or let through.